The marketing-claims-review skill in Anthropic's claude-for-legal product-legal plugin tells Claude to do research before clearing any copy. The target is the currently operative advertising and substantiation standards for the applicable jurisdictions and media. Its examples are FTC, NAD, state UDAP regimes, sector regulators for healthcare, financial and children's products, and platform-specific policies. Primary sources are to be cited with pinpoint references. Where Claude cannot verify the current standard, it is to flag the point for attorney verification and not state a rule it hasn't confirmed.